Whether the models that check a binder share training data or architecture with the tools that designed it is a question of independence, and it gets one explicit sentence in the report. Alongside that sentence stand a table comparing design/scoring predictors with checking predictors and, per design, three results: interface confidence summarized by predictor × seed, DockQ / iRMSD measured against the designed pose, and the consensus call. Anthropic's binder-gauntlet dossier template gathers all of this under "Binding evidence beyond the objective".